**My office runs on Outlook and I keep my personal stuff in Google. I assumed the Reclaim.ai add-on for Claude was Google-only. Am I stuck?**

No, that assumption is mistaken. The Reclaim.ai listing in the Claude marketplace says it supports both Microsoft Outlook and Google Calendar, so an Outlook calendar is covered as well as a Google one. The same listing describes Reclaim.ai as offering "advanced scheduling for personal and work calendars," which matches a setup with work events in one calendar and personal events in another. Microsoft Outlook and Google Calendar are the two calendar services that the listing names.